# Questions and answers for reviewers of a HIPAA-configured Claude Enterprise organization

The answers below assume that the organization has applied the HIPAA configuration, the setting that puts Claude Code and Cowork sessions in local mode under its Business Associate Agreement (BAA) with Anthropic.

**Where is the contractual list of what the BAA includes?**
The list of Eligible Services is in the Implementation Guide for HIPAA Entities, on the Anthropic Trust Center.

**If a feature is rated Covered, does the organization have to allow it?**
No. The rating means only that the BAA applies, so members can use the feature to process protected health information (PHI). Whether members should be allowed to use it is for the organization to decide, and bypass permissions mode is an example of such a decision.

**Is Cowork usable as soon as the configuration is applied?**
Cowork in Claude Desktop is covered under the BAA, but it is off at first. An Owner turns it on in **Organization settings > Cowork**.

**Can Claude Code Review keep reviewing GitHub pull requests?**
It can't. Claude Code Review is not available for as long as the HIPAA configuration is applied.

**What about Claude Security?**
Claude Security, the managed service that monitors repositories, is likewise not available under the configuration. For both services, no setting turns them on, so the question of BAA coverage doesn't arise.